**Questions and answers about AI Fluency for Scientists (beta)**

*What is it?*
It is a structured Claude Academy course, in beta, that teaches scientists an AI-fluent way of approaching their work.

*How long is it, and is there a badge?*
The course contains 40 lessons and takes about 3 hours. It offers no completion badge.

*What do learners make along the way?*
They make three things. One is a workspace where Claude already knows the learner's research, which ends the need to keep explaining it. Another is an agent that locates new papers in the learner's field and delivers a report every week. The third is a benchmark of five tasks that shows whether a new model does the learner's work better.

*Why build a personal benchmark when models have public scores?*
The course's position is that public scores say little about your own work, and new models are released often. A benchmark made of tasks that matter to you gives a repeatable measurement of whether AI is improving at those tasks.

*What else does the benchmark involve besides choosing tasks?*
You decide in advance what you will do when AI gets better at the tasks you selected.

*How quickly does the benchmark give an answer?*
With your own benchmark in place, you can tell in minutes whether a newly released model is better at your work.